The Zoom Chatbot API provides bot-level interactions in Zoom Team Chat. An application using it sends messages as a bot, and those messages appear from the bot. They can be rich and interactive, carrying buttons, forms, dropdowns and images, and the bot can handle user interactions through webhooks. The Zoom Plugin's API Selection Guide illustrates this with a support bot that asks "How can I help you?" and offers buttons such as Help Center, Contact Support and Report Bug.